**Claude Agent SDK (Python): what it adds over the Messages API**

The Claude Agent SDK for Python runs the agentic loop, the cycle of calling the model again each time it requests a tool, on the developer's behalf. Code built on the raw Messages API has to contain this loop itself:

```python
while stop_reason == "tool_use"
```

SDK code subscribes to a message stream instead. Session management, retry and streaming come included. Everything in Anthropic's Agent SDK workshop can still be built on the raw Messages API, but the workshop estimates that the SDK version needs roughly 50% fewer lines of code for equivalent behavior.